Attendees who spoke either English or Japanese had live simultaneous interpretation in both directions for the whole of Code w/ Claude 2026 Tokyo. English was the main language of the sessions, while a mark on the agenda identified those given in Japanese. Seeing a demo took no booking, since demos were open all day to anyone dropping in between sessions. Office hours worked differently at the Tokyo event: they needed advance sign-up and were conducted in English.